**A conversation about adding up latency gains**

Two engineers were partway through a measured latency search on a Claude API workload, weighing many changes on their eval. They had already swept model, effort and thinking, and several of those settings, called configurations, had been carried forward.

The newer engineer had a shortcut in mind. "Three changes each shortened the wait. Can I combine the three gains on paper and report the stack on our fastest configuration?"

"No," said her colleague. "A stack counts only once that exact configuration has been measured. Until then you have a guess."

"I did measure each one."

"Each one alone, against the baseline, our current setup. That was deliberate. If you measure a change on top of whatever was kept before it, the sequence you happened to choose decides who looks useful. So every lever gets a single measurement against the same reference, which tells you nothing direct about the levers running together."

She pointed out that the fastest configuration used a different Claude model from the baseline.

"That is a second gap. What you measured on one model is just an estimate on another. It's the reason each combination, each set of changes switched on together, gets run on every configuration we carried forward, with all the results in one table."

"One of my three was only timed on a single request. Was that wrong?"

"It was right, if that was the cheapest route able to see the change. But it showed you seconds only, and the same goes for anything sized from logs. That change has to meet the quality eval once. It can do so in a combination, or later, when we take each kept change out once to see what moves."